An administrator who wants one inventory of a Claude Enterprise organization's plugins does not need separate calls for organization marketplaces and members' personal marketplaces. A single Plugins API listing covers both, newest first by `created_at`. Send the request to `GET /v1/organizations/plugins` with an Enterprise Admin API key that holds `read:plugins`. Organizations outside Claude Enterprise, including Claude Platform (Claude Console) organizations, cannot use this API.